**Add** and **Save changes** are the two clicks that put someone on the test user list of a Sign in with Claude OAuth app (beta). On the app's **Settings** tab in the Claude Console, find **Test users**, enter the email address of the person's Claude account, and click **Add**. Repeat for each person, then click **Save changes**. The list matters because a new app starts in testing, where nobody else can sign in, colleagues included. The app's creator is on it from the start.